**Troubleshooting: 401 errors from the Ruby gem after `ant auth login`**

*Symptom.* A Ruby program that uses the `anthropic` gem with an `ant auth login` sign-in worked earlier, and now its Claude API calls fail with a 401.

*Cause.* Through at least gem version 2.22.0, the client reads the sign-in stored by the `ant` command-line tool but never renews it. Run `ant auth status` and look at the `expires` time. If that moment has passed, this is the likely explanation.

*Fix, in order:*

1. Leave the credentials setup as it is. The sign-in remains good, so there is no reason to move to an API key.
2. Run `ant models list`. That command renews the sign-in.
3. Should `ant models list` itself fail, sign in afresh with `ant auth login`.
4. If the 401 persists, find out whether `ant` and the gem are reading different configuration folders. `XDG_CONFIG_HOME` is the setting to check.

*When the work happens inside Claude Code.* With the Bash sandbox turned on, a renewal that the agent runs by itself cannot save the new token, and the user may end up having to sign in again. The agent should ask the user to type the command at the Claude Code prompt:

```
! ant models list
```

If that fails, the user types `! ant auth login` at the same prompt.